A blocked link between a company's staff organization and the organization that carries its customers' Claude traffic can come from acting in the staff organization too early. Requesting zero data retention (ZDR) for it is one possible cause; accepting terms there, or opening https://portal.anthropic.com (the Verification Portal) from it, are the others. To get Enterprise Frontier Safeguards (EFS), which is in beta, for that internal organization, avoid all three until it has been linked.